Three AWS values sit in Ingrid's terminal environment: an access key ID, a secret access key and a session token. She is a platform engineer at a publisher, and she wants to use curl to look up an agent's memory container on Amazon Bedrock without writing request-signing code.

The documented curl example for the beta Retrieve a Memory Store endpoint of Claude Managed Agents on Amazon Bedrock authenticates with AWS SigV4 signing, using three pieces:

```bash
--aws-sigv4 "aws:amz:$AWS_REGION:bedrock" \
--user "$AWS_ACCESS_KEY_ID:$AWS_SECRET_ACCESS_KEY" \
-H "x-amz-security-token: $AWS_SESSION_TOKEN"
```

The `--aws-sigv4` string contains the region and ends in `bedrock`. The `--user` option joins the access key ID and secret key with a colon, and the session token travels in the `x-amz-security-token` header. Ingrid adds these to her `GET /anthropic/v1/memory_stores/{memory_store_id}` request, which retrieves the memory store, a named container for agent memories.